**Trace file names and turn fields**

`traces/<id>_rep<k>.json` stores the verbatim conversation for rep `k` (one repetition) of case `<id>` in a `/claude-api hillclimb` round on a Claude-powered app. The content is a JSON list of turns:

```
{role, content, thinking?, name?}
```

`role` is `system`, `user`, `assistant`, `tool_call` or `tool_result`, while `thinking` and `name` are optional. Each round keeps its own `traces/` directory, which lets the analyzer that reads transcripts between rounds diff one case and rep across `baseline/` and a later variant such as `v2/`.